Inline completions, codebase-aware chat, inline editing and tools that ease developers' day-to-day burdens are the features that Sourcegraph CTO and cofounder Beyang Liu named when he described an assistant that "accelerates the inner loop of software development." Its chat and other tools are context-aware: they draw on an analysis of the whole codebase and consider the full scope of a project, not isolated snippets of code. The assistant is Cody, Sourcegraph's AI coding assistant.